Add a Telemetry Destination Workspace is a beta Claude API endpoint that adds one workspace to a telemetry destination's workspace list.

```
POST /v1/organizations/telemetry_destinations/{destination_id}/workspaces/{workspace_id}
```

The path names both the destination, which is an OpenTelemetry destination registered for the organization, and the workspace to add. Workspace lists belong to destinations with `include` or `exclude` coverage, and a list holds at most 1,000 workspaces.